**Q: We have several MCP servers in Claude Code. Can I check write operations across all of them without listing each server, and separately log what the memory server does?**

Yes. The hook matcher `mcp__.*__write.*` matches any tool whose name starts with `write` from any MCP server. Put it in one `PreToolUse` matcher group, and add a second group with `mcp__memory__.*` for all memory server tools:

```json
{
  "hooks": {
    "PreToolUse": [
      {
        "matcher": "mcp__memory__.*",
        "hooks": [
          {
            "type": "command",
            "command": "echo 'Memory operation initiated' >> ~/mcp-operations.log"
          }
        ]
      },
      {
        "matcher": "mcp__.*__write.*",
        "hooks": [
          {
            "type": "command",
            "command": "/home/user/scripts/validate-mcp-write.py"
          }
        ]
      }
    ]
  }
}
```

The first group appends a line to a log before each memory server operation. The second runs your validation script before MCP write tools are called.